A coding task can prompt a suggested handoff from one Anthropic product to another. On detecting such a task, Claude Cowork itself offers to start a session in Claude Code, the tool Anthropic recommends for production code across a repository. Anthropic describes this behavior in its Claude Cowork Product Guide, under the tip about knowing when to hand work off.